**The network rule is in place. Why should I care about local sockets?**

*My self-hosted Claude Code runner VM can only reach the Agent Proxy, so I figured the host was done.*

Not yet. Sessions run as the runner's user, so the host has a requirement of its own: no local service and no Unix socket that this user can connect to may forward traffic or run actions for it.

On a VM, the example runner unit hides host sockets under `/run` and `/tmp`, but other places need a manual look. Search the remaining folders for socket files that the runner's user can write to. Then read `/proc/net/unix` for listening sockets that have a name but no file. Stop or move any such service that forwards traffic or runs actions for the runner's user. The self-hosted Agent Proxy is in public beta.